`web_fetch_tool_result` comes first in the Claude API response that continues a mixed turn, provided Claude called the `web_fetch` server tool directly alongside a client tool. Its `content` is a `web_fetch_result` with the `url` and a `document`:

```json
{
  "type": "web_fetch_tool_result",
  "tool_use_id": "srvtoolu_01HxbWnMRmbWyMfUtJKC45rA",
  "content": {
    "type": "web_fetch_result",
    "url": "https://example.com/article",
    "content": {
      "type": "document",
      "source": {
        "type": "text",
        "media_type": "text/plain",
        "data": "Full text content of the article..."
      }
    }
  }
}
```

Claude's newly generated text follows this block, and the response has a fresh `stop_reason`, for example `end_turn`.